The advisor on Claude Platform (beta) is a higher-intelligence model that gives strategic guidance to the model doing the work, and each API has its own switch for it. On the Messages API, the request's `tools` gains a tool of type `advisor_20260301` whose `model` field names the advisor, and the beta header `advisor-tool-2026-03-01` is required. On Claude Managed Agents, the switch is an `advisor` entry in the agent's `multiagent` block:

```
"advisor": {"type": "enabled", "model": ...}
```

The advisor model goes in place of the dots.